# Design note: how much polling a Claude Code session needs

A team wants Claude Code to respond when CI fails. The first design question is whether a timer is needed at all, and the options range from no polling to scheduled work outside the session.

**Push with Channels.** Channels let a session react to events as they happen. CI can push the failure into the session directly, which removes the need to poll.

**Pursue a condition with `/goal`.** When the aim is for the session to keep working turn after turn until a condition is met, `/goal` is the matching feature, since it is not driven by an interval.

**Adapt with a dynamic `/loop`.** The `/loop` bundled skill repeats a prompt, and leaving out the interval replaces the fixed cron schedule with a delay that Claude chooses after each pass:

```text
/loop check whether CI passed and address any review comments
```

The delay falls between one minute and one hour. It is brief while a build is wrapping up or a PR is active and longer when nothing is pending, and Claude prints both the delay and its reason as each iteration ends.

**Stream with Monitor.** In sessions where the Monitor tool is available, Claude may answer a dynamic `/loop` request by using Monitor, which starts a background script and streams every output line back. This often costs fewer tokens and responds faster than repeated prompts.

**Place the timer deliberately.** If a schedule is still the right design, Claude Code offers three, each customizable: `/loop` for quick polling within a session, Desktop tasks for work that needs local files and tools, and cloud tasks for work that should run reliably without your machine.